Before launch, the founder of a server-monitoring startup wants a cost estimate for a feature that explains crashes from raw log files. Some logs are short; others run to hundreds of thousands of tokens. The plan is to use Claude Haiku 5.5.

Size limits leave plenty of room: Claude Haiku 5.5 has a 1M-token context window and up to 128K output tokens. The estimate needs two price rows, though, because the rate depends on prompt length:

| Prompt size | Input / output per MTok (million tokens) |
|---|---|
| 100K tokens or fewer | $0.10 / $0.50 |
| Above 100K tokens | $0.50 / $2.50 |

The higher rates are five times the lower ones. A prompt of exactly 100K tokens still gets the lower price. The founder can filter noisy log lines to keep typical prompts at or under 100K tokens and budget the higher rates for the large logs.